**Annotated request: the `block_binding` field on Claude Haiku 5.5 (beta)**

Imagine a Claude API call to Claude Haiku 5.5 that was rejected because a returned thinking block failed the prefix check. The 400 `invalid_request_error` follows this template:

```text
messages.{i}.content.{j}: Invalid `signature` in `thinking` block. The block is bound to a different conversation. Remove the block, or set `thinking.block_binding.prefix_mismatch_behavior` to "drop_block".
```

The path at the front locates the earliest block that failed. Taking the message's second suggestion gives the retry this `thinking` value:

```json
{
  "type": "adaptive",
  "block_binding": {
    "prefix_mismatch_behavior": "drop_block"
  }
}
```

**`"type": "adaptive"`.** Claude Haiku 5.5 and Claude Sonnet 5.5 support `block_binding` only under adaptive thinking, so this line is mandatory on those two models.

**`"block_binding"`.** The field belongs to a beta feature, and the request must include the beta header `thinking-binding-controls-2026-08-01`. Omitting it trades one 400 for another, whose text finishes with `block_binding: Extra inputs are not permitted`. That second error has three listed fixes: attach the header, switch thinking on, or take the field out of the request.

**`"prefix_mismatch_behavior": "drop_block"`.** This value is what allows the conversation to move beyond the mismatch.

**What the JSON cannot show.** The setting is needed for more than one call. Both the header and the field go on the retry and then on each subsequent request in the same conversation. An application should therefore record, alongside the conversation itself, that these two items are required, so that whichever code path builds the next turn adds them again.